A board-game café chain is prototyping an agent that writes and runs scripts for tournament brackets. Its developer tried both gVisor and Kata on the Amazon EKS nodes available, and neither will run there. Is the project stuck?

Self-hosted Claude Managed Agents leaves one more option. On Amazon EKS, Azure Kubernetes Service (AKS), or a cluster configured as `generic`, sandboxes can run under `runc` when the nodes can't run gVisor or Kata. A sandbox is the pod that each session gets for the agent's shell and file tools.

The fallback costs isolation. Under `runc`, every sandbox shares the kernel of the node that hosts it, so it's less isolated than under a sandboxed runtime. The cluster's other prerequisites include the upstream Agent Sandbox controller with its extensions and a network plugin that enforces NetworkPolicy.